`refresh` is the part of an `mcp_oauth` credential (an OAuth credential for an MCP server, kept in a Claude Managed Agents beta vault) that holds the token refresh settings. For Slack, written with the PHP SDK, it names the endpoint `https://slack.com/api/oauth.v2.access`, the client ID, the scopes `channels:read chat:write`, the refresh token and a `client_secret_post` block with the client secret.

```php
'refresh' => [
    'token_endpoint' => 'https://slack.com/api/oauth.v2.access',
    'client_id' => '1234567890.0987654321',
    'scope' => 'channels:read chat:write',
    'refresh_token' => 'xoxe-1-...',
    'token_endpoint_auth' => [
        'type' => 'client_secret_post',
        'client_secret' => 'abc123...',
    ],
],
```